No edit should reach a deck before its owner has looked at the planned changes. That rule shapes the workflow of deck-refresh, the skill in Anthropic's pitch-agent plugin for swapping new figures into an existing presentation. Claude first gathers the new data, then reads the whole deck to locate every old value, and then stops at an approval gate where the user sees the plan. Only in the fourth and last phase does it make the changes, keep the formatting intact and report the outcome.